Avoiding architectural dead ends and scaling an agent system systematically are the two benefits that Anthropic attributes to understanding how agent patterns can be combined. The reasoning is that an architecture chosen at the outset often changes: systems in production frequently grow into strategic mixtures of several patterns. Anthropic calls these mixtures hybrid architectures in its Building Effective AI Agents guide, which presents its own decision framework for pattern selection as a source of clear starting points.